"We had plenty of allowance left, so why were we throttled?" asks a developer at a veterinary clinic group. Her tool sets Claude up in a new Slack channel for each clinic, her own counter showed the organization well under its write limit, and a request still came back `429`.

The Claude Tag API, in beta for Claude Enterprise organizations, has a change budget for `POST` and `DELETE` requests: a burst of 60, then 1 per second. A request to set up a channel has a second possible source of `429`, namely Slack's own rate limits. A local counter that tracks only the API's budget can't predict that one.

Her tool doesn't need to tell the two causes apart. After any `429`, it reads the `retry-after` response header, waits that many seconds and then sends the same request again.